**Blocked on an admin, but not really**

Tom, a product analyst at an insurance software vendor, wants Claude to sort customer complaints into ranked themes. His company's admin manages plugins, and the one he read about isn't available to him yet. He assumes he has to wait before he can start.

He doesn't. In the Claude Cowork feedback synthesis workflow, the Product Management plugin and its `/synthesize-research` skill are an optional starting point. If an admin manages plugins and it isn't available yet, Tom skips that step. He puts his feedback files in one folder, points Claude at it, and writes the request himself: cluster everything into 5 to 7 themes, count frequency and severity, pull the best customer quote for each, and write a one-page Voice of Customer brief for roadmap review. That prompt works without the plugin.